A pottery studio's booking page needs a larger "Sign up with Claude" button. Searching the styles for the text size, the developer finds the same number in two places and is unsure which to edit:

```css
font: 500 0.875rem/1.4286 ui-sans-serif, system-ui, -apple-system, "Segoe UI",
  Roboto, "Helvetica Neue", Arial, sans-serif;
font-size: 0.875rem;
```

These lines come from the `.claude-button` rule of the Claude button, part of Claude Platform OAuth, a Beta Service that can change and might not be suitable for production. Resizing means changing only the separate `font-size` line; the `0.875rem` inside the `font` shorthand stays as written. No other edits are needed, because the height, padding, gap, corner radius and logo all scale with the button's font size. The 1-pixel border and the focus outline are the two exceptions and keep their sizes.